**Decision guide: should a React Native Zoom join call include `password`?**

Developers using the Zoom plugin, a partner-built Claude plugin in the GitHub repository anthropics/knowledge-work-plugins, will find a Zoom Meeting SDK example for React Native titled "Join Meeting Pattern". It imports `useZoom` from `@zoom/meetingsdk-react-native`, obtains the SDK object through `const zoom = useZoom();`, and then awaits `zoom.joinMeeting`:

```tsx
import { useZoom } from '@zoom/meetingsdk-react-native';

const zoom = useZoom();

await zoom.joinMeeting({
  userName: 'participant-name',
  meetingNumber: '123456789',
  password: 'meeting-password',
  userType: 1,
});
```

The call receives one object. Its name, meeting number and password values are stand-ins to be replaced, the meeting number is a string, and `userType` carries the value `1`. Whether to keep the `password` line depends on two questions.

**Does the API itself demand a password?** By the plugin's account it does not. In the API shape of `joinMeeting`, meaning the form of object that the method accepts, `password` is an optional field.

**Do the meeting's settings demand one?** They may. The plugin warns that meeting settings can make the password mandatory even though the API shape leaves it optional.

From those two answers the choice follows:

- If the meeting's settings require a password, keep the `password` field and replace `'meeting-password'` with the real value.
- If the meeting's settings do not require one, the API shape allows the field to be omitted.